A QA tester for a sales coaching app files a bug: the Windows client crashes when a coach leaves a call while a trainee is still presenting. The developer assigned to it suspects leftover state.

The Zoom plugin's screen share guide for the Zoom Video SDK for Windows lists this symptom, a crash on session leave, and gives not unsubscribing from shares as the cause. The fix is to call `unSubscribeWithView` before cleanup, going through every tracked share subscription and unsubscribing each. The guide's example calls this method from `onSessionLeave()`:

```cpp
void CleanupAllShares() {
    for (auto& sub : activeSubscriptions_) {
        if (sub.isSubscribed && sub.action) {
            IZoomVideoSDKCanvas* canvas = sub.action->getShareCanvas();
            if (canvas) {
                canvas->unSubscribeWithView(mainShareWindow_);
            }
        }
    }
    activeSubscriptions_.clear();
}
```

Here `activeSubscriptions_` holds the tracked shares and `mainShareWindow_` is the window showing them.